**Q: Quick check before I add the `server-side-fallback-2026-07-01` header: what's the full model list? I heard it was Opus only.**

It covers more than Opus. Server-side fallback, the beta feature in which the Claude API retries a refused request on another model and returns one response, supports ten models across four families:

- Fable: `claude-fable-5-2`, `claude-fable-5-1`, `claude-fable-5`
- Mythos: `claude-mythos-5-2`, `claude-mythos-5-1`
- Opus: `claude-opus-5-6`, `claude-opus-5-5`, `claude-opus-5`
- Sonnet: `claude-sonnet-5-6`, `claude-sonnet-5-5`

Compare the exact ID in your config against this list, because the versions differ by family: Fable and Opus each have three supported IDs, while Mythos and Sonnet each have two.